Claude Desktop on third-party (3P), the deployment mode that sends model inference to a provider the organization configures, offers the full Claude Desktop experience. Users get the Claude tab and the Code tab, including file creation, multi-step research, and sub-agent coordination. Unified Claude combines chats and longer tasks into one experience. Inference and billing for this work are handled by the chosen provider.